A team times a short Claude task at `low` effort and finds that it still misses the speed they need. Another team runs an integration that was written and tested without thinking, Claude's reasoning before an answer, and hasn't yet had the chance to retest it. These two cases, measured slowness at `low` effort and code awaiting a retest, are the ones that call for turning off thinking on the Messages API, on a model that allows it.